Wills, trusts, tax returns and statements are the document types covered by the document intelligence capability of one Claude marketplace plugin for financial advisors. Five other key capabilities accompany it: Annual Tax Lookback reports, executive summaries, risk analysis, estate snapshots and client lookup. All six belong to Wealth.com, which brings estate-planning intelligence into Claude.